Every tool call made through the Wingspan plugin for Claude follows a common set of rules on four topics: what the tools cannot do, previewing a write, paging and ids. One component of the plugin keeps these rules, and its description asks that it be loaded ahead of any call to a Wingspan tool. That component is using-wingspan-tools.